`CreateFile` and `CreateBatchInference`, once denied on a Claude Platform on AWS workspace, stop uploads and new batches and nothing more. The Deny does not extend to related actions. Getting, listing and deleting files remain undenied, as do getting, listing, canceling and deleting batches. A principal can still use them if an Allow policy grants them. For a complete lockdown, every one of those actions has to appear by name in the Deny.